Searching the repository of a used-bookstore's listing tool turns up no secret at all, which puzzles the developer who has a new key ready to install. The Python code just builds a client and calls Claude.

Keys are meant to stay out of source control, so the empty search is expected. An integration usually gets its API key from the `ANTHROPIC_API_KEY` environment variable or from a secrets manager entry. When a legacy workspace key gives way to a personal or service account key, that is normally where the swap happens. The client constructor shows which applies:

```python
client = Anthropic()  # reads ANTHROPIC_API_KEY
# Or pass a key that you load from a secrets manager:
# client = Anthropic(api_key=key_from_your_secrets_manager)
```

She updates the variable or the entry. If the new key is scoped to the organization, her Claude API requests must send the `anthropic-workspace-id` header as well.